**Q: Where in `messages` is a mid-conversation system message allowed? I want the rule before I wire this up.**

The Claude API accepts a mid-conversation `role: "system"` message in two positions: after a user message, or after an assistant message that ends in a server-tool result. A user message carrying `tool_result` blocks qualifies, which is why reminders usually sit right after it. Any other position, such as after an assistant reply that ends in ordinary text, returns a 400.

Treat that 400 as a placement error. It is separate from preserved thinking, the check on models such as Claude Fable 5.2 that matches each `thinking` block against the conversation that produced it. The fix is to move the message, and hunting for edited history won't help.